**I'm planning a long sailing trip around the Caribbean and I use Claude to draft my travel blog. Which islands will it work from?**

Twelve Caribbean countries are supported locations for Claude. In the north, you can access it from the Bahamas, Jamaica, Haiti and the Dominican Republic. Heading down the eastern chain, it is available in Antigua and Barbuda, Saint Kitts and Nevis, Dominica, Saint Lucia, Saint Vincent and the Grenadines, Barbados, Grenada, and Trinidad and Tobago. Dominica and the Dominican Republic are separate countries, and both are covered. For any other stop on your route, look it up by name in the Claude Help Center article "Where can I access Claude?".